**We have a weekly meeting set up just the way we like it, and I'd love to reuse it as a template. Can the Zoom API do that, and can it show me which templates exist?**

It can do both. The Zoom Meetings API's Templates tag has two operations, and they share the path `/users/{userId}/meeting_templates`. Sending POST creates a meeting template from an existing meeting, with operation ID `meetingTemplateCreate`. Sending GET lists meeting templates, with operation ID `listMeetingTemplates`. The Zoom plugin for Claude in anthropics/knowledge-work-plugins lists these in its Meetings reference, which also says to check the Zoom API Hub operation page for exact scopes before implementation.